**Making Zoom accept an app's callback address**

Zoom treats the URLs in an app's OAuth allow lists as valid OAuth redirects, so the callback address has to be entered there. The Zoom plugin's team-chat setup guide advises adding the full redirect URL to those lists when authorization fails on the redirect. A redirect URL missing from the allow list is what the guide identifies as the cause of an OAuth redirect error.